# Postmortem: the nightly cleanup agent that ran twice

**What happened.** Our log-cleanup agent runs as a scheduled deployment in Claude Managed Agents (beta, header `managed-agents-2026-04-01`). A scheduled deployment starts agent sessions on its own from a cron schedule. Ours used `"30 1 * * *"` in `America/New_York`, and on the night the clocks fell back it started two sessions.

**How we confirmed it.** Each trigger attempt leaves a deployment run record, so we listed them with the Python SDK (`client` is the Anthropic client):

```python
for run in client.beta.deployment_runs.list(
    deployment_id=deployment.id,
):
    print(run.created_at, run.session_id or run.error.type)
```

Two lines for that night printed session IDs. Passing `has_error=True` narrows the list to failed runs, where `run.error.type` and `run.error.message` give the reason, and that filter showed nothing for the date. Besides `created_at`, `session_id` and `error`, a run object holds `type: "deployment_run"`, its own `id`, the `deployment_id`, the `agent` with `id` and `version`, and a `trigger_context`. For scheduled triggers the context looks like `{"type": "schedule", "scheduled_at": "2026-05-09T00:00:00Z"}`.

**Cause.** The platform behaved as designed. Cron schedules match the literal local wall clock. That rule is why `"0 20 * * *"` in `America/New_York` fires at 8:00 PM under both EST and EDT. It also means that a local time occurring twice on a fall-back day fires twice, and 1:30 AM was such a time. The reverse happens in spring: a time that doesn't exist on the spring-forward day, such as 2 AM, is not triggered at all.

**Fix.** The cleanup cannot tolerate duplicates or gaps, so its schedule now sits at 4:30 AM, outside the 1–3 AM local window. Scheduling in UTC was the other valid remedy.